A junior developer sits in a design review where colleagues argue about how many "legs" the Zoom login should have, and he cannot follow. The terminology table in `zoom-oauth`, the authentication reference skill of the Zoom plugin for Claude (anthropics/knowledge-work-plugins), defines the words.

Two-legged OAuth has no user involved: the exchange is client ↔ server. Three-legged OAuth has a user involved: user ↔ client ↔ server. M2M is short for Machine-to-Machine and refers to backend services.

The argument in his meeting thus comes down to whether a person takes part in the authorization. The skill ties these names to Zoom's use cases as well. Account Authorization, with grant type `account_credentials`, is called two-legged OAuth and M2M, and User Authorization, with `authorization_code`, is called three-legged OAuth.